Each Sunday, a fitness-coaching platform writes a training recap for every member using Claude Opus 4.7. The founder wants a weekly cost figure, and she asks whether a bulk job has to be paid at the same rate as live chat.

Claude Opus 4.7 charges $5 per million input tokens and $25 per million output tokens (MTok means one million tokens). Suppose the recaps consume 40 million input tokens and 8 million output tokens. At base prices that is $200 for input plus $200 for output, or $400 in total. The Batch API fits this bulk work because its requests get a 50% discount on both input and output. The effective rates become $2.50 and $12.50 per MTok, and the same weekly run costs $200.